**I need to create a Patient and an Observation about that patient over FHIR, and I can't end up with only one of them saved. A transaction bundle guarantees that, right?**

Right. The bundle reference in the `fhir-developer` skill, part of Anthropic's Claude for Healthcare plugin, describes a FHIR transaction Bundle as atomic, or all-or-nothing. Either every entry succeeds together, or the entire bundle fails. The reference recommends it for related data that must succeed together, and its own transaction example creates a Patient and an Observation that points to that Patient. The outcome is a single success or failure for the whole bundle, so your client does not have to deal with a partly applied request. You choose this behavior by setting `"type": "transaction"` on the Bundle.